Two colleagues at an architecture firm disagree about a model. Their helper opens drawing files in a desktop viewer and exports them by clicking through menus, and it calls Claude on Amazon Bedrock (bedrock-runtime). One wants Claude Opus 5.6, and the other prefers Claude Mythos 5.

The computer use tool, which lets Claude see the screen and drive mouse and keyboard, settles it by platform. On Amazon Bedrock (bedrock-runtime), the Messages API offers it as available for Claude Fable 5.2, Mythos 5.2, Fable 5.1, Mythos 5.1, Fable 5, Opus 5.6, Opus 5.5, Opus 5, Opus 4.8, Sonnet 5.6, Sonnet 5.5, Sonnet 5 and Haiku 5.5. It is in beta, with a required beta header, for Claude Opus 4.7, Opus 4.6, Opus 4.5, Sonnet 4.6 and Haiku 4.5.

Claude Opus 5.6 is covered. Claude Mythos 5 is not listed there, although Mythos 5.1 and Mythos 5.2 are.